Some requests in an IT help channel cannot be closed with a policy answer, since the person in charge has to approve or decline them. What that owner needs is a single ticket, assigned to them, with the context already written in. Claude Tag, Anthropic's way of adding @Claude to a channel, produces that ticket when the channel's ticketing tool has been connected with write access. Claude prepares the handoff and the owner makes the call.